A piano teacher with a dozen young students has run out of fresh material for reading music at first sight. Her students have played every page in her books so often that they now play them from memory, which defeats the purpose. She wants new pieces whenever she needs them, matched to how far along each child is.

Sight Reading, a plugin in the Claude marketplace, creates new piano sight-reading exercises on demand. It offers six levels, running from first lessons to intermediate. The exercises are engraved, meaning set as finished music notation, and they arrive as a PDF she can print for the music stand. Playback comes with them, so a student can hear an exercise as well as read it. To get the plugin, she opens its marketplace listing and selects "Add to Claude".